Presenting year-end campaign results to a nonprofit's board is the final step in Claude Academy's tutorial "Plan a year-end campaign with Claude". Once the campaign has ended, its results become the material for a short slide deck meant for the board. The operations lead who ran the campaign on five hours a week receives that board deck from Claude Cowork.